**Where Claude's GitHub integration is managed**

The GitHub integration is built into Claude and has its own page at https://claude.ai/customize/connectors/integration-github. You manage the integration from that page whether or not you've connected it. The integration lets you add a repository to a conversation, or files and folders from a repository to a project, so Claude can read your code. On Team and Enterprise plans, connecting an account there requires GitHub to be turned on for the organization.